The Claude Code Analytics API, the Rate Limits API, the Compliance API and organization webhooks each cover one administrative area on Claude Platform. The first monitors developer productivity and Claude Code adoption. The Rate Limits API reads the limits configured for an organization and its workspaces, and it sets workspace rate limits. The Compliance API retrieves audit and activity data, although a Console Admin API key reaches only part of it. Organization webhooks let you register endpoints for events about enforcement actions on the organization's user profiles.